A query that checks Office agent spans for a null `mcp.*` value will not match spans from Amazon Bedrock, Google Vertex AI or gateway deployments, because missing attributes are omitted outright rather than sent to the custom OpenTelemetry collector as null keys. Those deployments also emit no `file.upload` span. File upload and MCP server connections belong to the Claude platform, so this data exists only when a user signs in with a Claude account. The span schema labels such fields [claude.ai-only].